Testers of Sunita's bus-timetable server have two complaints. A mistyped stop name returns only "Something went wrong," and asking for the next departure dumps the entire day's schedule for every route. She wants Anthropic to list the server.

Both complaints match requirements for Model Context Protocol (MCP) servers in the Anthropic Software Directory Policy. MCP servers must handle errors gracefully and give helpful feedback rather than generic error messages. Sunita could reply that the stop name was not found and ask for it again.

MCP servers must also be frugal with tokens. The amount a tool call uses should be roughly commensurate with the complexity or impact of the task, so a next-bus question deserves a short answer. When possible, users should be given options to exclude unnecessary text from the response, such as leaving out routes they did not ask about.